**Q: What fields go in the request body when I create a Grafana alert rule over HTTP?**

Send `POST /api/v1/provisioning/alert-rules`. The endpoint reference in the grafana-api skill, shipped with the grafana plugin in anthropics/claude-tag-plugins, lists these body fields:

```
{"title","folderUID","ruleGroup","condition","data":[{"refId","relativeTimeRange","datasourceUid","model":{...}}],"noDataState","execErrState","for","keepFiringFor","labels","annotations"}
```

So the top level carries `title`, `folderUID`, `ruleGroup`, `condition`, `data`, `noDataState`, `execErrState`, `for`, `keepFiringFor`, `labels` and `annotations`. The `data` field is an array, and each entry holds `refId`, `relativeTimeRange`, `datasourceUid` and a `model` object. Include the header `X-Disable-Provenance: true` if people should be able to edit the rule in the Grafana UI afterward.